**Should I add a "reasoning" field so Claude's thinking passes schema validation?** *A colleague told me that once you attach a schema on Claude Opus 5.5, everything it generates has to match, thinking included.*

Your colleague is mistaken, and you don't need that field for thinking. With structured outputs, the Claude API compiles your JSON schema into a grammar. On Claude Opus 5.5, Claude Mythos Preview and every other model with a version of 5.5 or lower, the grammar's state resets between sections of the response. Because of that reset, Claude's thinking isn't bound by the schema.

Design the schema around the data that your application needs back, and let thinking run in its own section without any schema constraint.